**I can see the self-hosted Agent Proxy is up, yet a runner keeps failing sessions with a TLS handshake error. The certificate looked fine when I set it up. What else could it be?**

Start with the port: make sure the one in the proxy's address is the self-hosted Agent Proxy's TLS port. Then look again at the certificate the runner is shown, which is the listener certificate, `tls.crt`, or a TLS terminator's certificate if you use one. It must name the host in the proxy's address, and it must be unexpired, so a certificate that was valid at setup may no longer pass. Finally, check the runner's side and confirm that it trusts both certificate authorities (CAs). These checks apply whenever the runner's reason is a certificate or TLS handshake failure.